One code path can serve both the opening turn of a chat and the recovery after its stored copy becomes unusable. With message threads, the Messages API beta that retains a Claude conversation for a short time, both cases call Python's `client.beta.messages.create` with `system=SYSTEM`, `messages=history + new_messages` (your transcript plus the current turn), `thread={"type": "create"}` and `betas=["message-threads-2026-08-12"]`. The old thread is left behind. Unless Claude's reply is a refusal, its `id` replaces the saved one as the next `previous_message_id`. Used for recovery, this create request is called a replay.